**`extends` and `implements` with `MessageParam` in `@anthropic-ai/sdk` v1**

`MessageParam` in v1 of the Claude API TypeScript SDK (API version `2026-10-21`) is defined as `UserMessageParam | AssistantMessageParam | SystemMessageParam`, one type per role. TypeScript does not allow an interface to extend a union or a class to implement one, so declarations built on the earlier single interface have to be rewritten. An intersection in a type alias keeps all three roles:

```typescript
// Before
interface StoredMessage extends Anthropic.MessageParam {
  id: string;
}

// After
type StoredMessage = Anthropic.MessageParam & { id: string };
```

Naming the type of a single role is the other option.